**Those empty brackets are part of the name**

Lena is building a team-chat bot for a sports league's office that posts only certain kinds of events. She took the trailing `[]` on the filter name for shorthand meaning "accepts a list" and sent plain `activity_types`. She expected either filtered events or, at worst, an unfiltered feed, but the call returned a 400.

In the Claude Compliance API, array filters, which accept several values, carry the `[]` suffix in the parameter name itself, so the defined name is `activity_types[]`. Without the suffix the endpoint sees a parameter it does not define, and the API rejects unrecognized parameters instead of ignoring them. The `invalid_request_error` message names the parameter she sent and, because a missing `[]` is a near miss, suggests the defined name. Retrying the same request will not help. Lena renames the key to `activity_types[]` and resends.